Meeting minutes in a homeowners' association portal are assembled in memory from form entries. To get them to the Claude API, the Ruby developer writes each set to a scratch file, uploads it, and deletes it.

The scratch file can go. In the Anthropic Ruby SDK, the `file:` parameter of `anthropic.files.upload` accepts file contents directly (for example `File.read("/path/to/file")`) or a `StringIO`. When the developer wants to choose the file name, the content type, or both, `Anthropic::FilePart` wraps the contents with those details.

```ruby
require "stringio"

anthropic = Anthropic::Client.new
minutes = "Item 1: pool schedule approved."

# Upload from memory
anthropic.files.upload(file: StringIO.new(minutes))

# Set the name and content type ("..." stands for the content type)
file = Anthropic::FilePart.new(minutes, filename: "march-minutes", content_type: "...")
file_metadata = anthropic.files.upload(file: file)
puts(file_metadata.id)
```

The portal wants a meaningful name on each upload, so the `FilePart` form fits.